Arfiti Estonia is a plugin in the Claude marketplace on claude.com that acts as the Estonia country pack for the Arfiti ERP. Payroll is one of the areas named in its listing: the plugin covers gross-to-net payroll, and it does so with the Estonian TSD declaration. The monthly VAT return and the annual report are listed beside it.